**My script that manages Claude Enterprise groups just came back with `rbac_group_not_found`, and I'm not sure what to make of it. What does that mean, and what's in the error?**

In the Claude API's beta RBAC Groups endpoints, `rbac_group_not_found` means that the RBAC Group is not one of the organization's groups. The error comes with HTTP status 404.

The error has `error_code: "rbac_group_not_found"` and a `details` field. That field is a `BetaRBACGroupNotFoundErrorDetails` object, which repeats the same code:

```
details: BetaRBACGroupNotFoundErrorDetails
  error_code: "rbac_group_not_found"
```

To see which groups the Claude Enterprise tenant does have, you can call `GET /v1/organizations/rbac_groups` and compare the result with the group that your script referred to.